The grading target is a decision that every Claude app eval with multi-turn conversation inputs must make before it is built. It states which part of the conversation receives a grade, and there are three candidates. The eval can grade only the final response, it can grade each assistant turn independently, or it can grade the trajectory, meaning the conversation taken as a whole. Pin this choice down while defining what an eval input is.